**`Couldn't send feedback: not signed in` in Claude Code**

One form of the `Couldn't send feedback` message, shown when a report from the `/feedback`, `/bug`, or `/share` dialog isn't confirmed by the feedback service, continues with `: not signed in. Run /login, then retry.` The cause is the missing sign-in, and the report should be treated as not received. Run `/login` in Claude Code, then submit the report a second time.